An IT administrator at an architecture firm tries to sign in from his terminal to manage the firm's Claude organization. He runs `ant auth login --profile admin --admin`, and the `ant` CLI answers:

`This organization doesn't allow signing in without an API key`

There is a way to still get an access token for the Admin API, Claude Platform's interface for managing members, workspaces, invites, and API keys. He reruns the sign-in commands with `--scope "org:admin"` in place of `--admin`:

```bash
unset ANTHROPIC_API_KEY
ant auth login --profile admin --scope "org:admin"
export ANTHROPIC_AUTH_TOKEN=$(ant auth print-credentials \
  --profile admin --access-token)
```

The token obtained this way can manage the organization, but it can't call Claude. That suits his membership tasks. Any script that also sends prompts to a model needs another credential for those calls. Obtaining an `org:admin` token requires the admin role.